New values for a Slack workspace's Claude Tag configuration, such as `"enabled": true` or `"instructions": "Keep replies short."`, are nested inside one object in the JSON request body rather than placed at its top level. In the Claude API's beta Update Slack Workspace endpoint, `POST /v1/organizations/claude_tag/slack_workspaces/{id}`, that object is the `settings` parameter, whose type is named `BetaClaudeTagSettingsUpdate`.